According to its Claude marketplace listing, the Windsor.ai for Web Analytics plugin reports on data from two Google tools. From Google Analytics 4 (GA4) it reports sessions, users, engagement, key events and revenue, broken down by channel and landing page. From Google Search Console it reports clicks, impressions, CTR (click-through rate) and position, broken down by query and page.